**Q: I keep seeing strings like `files.get` and `messages.create` while reviewing access for Claude on Google Cloud. How do I read these, and can I tell which ones are safe read-only permissions?**

They are the short form of the `claude.googleapis.com` IAM permissions for Claude Models on Google Cloud (Anthropic managed), written as `resource.verb`. In `messages.create`, the resource is `messages` and the verb is `create`. The verb tells you what you want to know: `get` and `list` permissions are the read-only ones. In total, 74 permissions cover 118 routes, so a single permission can authorize several routes. One caution for your review is that some of those routes might not be available to your organization, so a permission existing doesn't prove you can use its feature.